**Opening a dataset to a single Slack channel**

Aiko manages analytics for a publisher. She wants Claude in the sales-reporting channel to read one Google Cloud resource, while Claude in other channels gets nothing, and she'd rather not create an extra account for it.

Claude Tag's Google Cloud identity connection supports this in its form without a service account: IAM roles are granted on each resource directly to the federated identity. An agent is Claude's identity in one Slack channel, and its subject is the token value that names it. To grant a role to one agent, Aiko uses the full subject, unescaped:

```text
principal://iam.googleapis.com/projects/123456789/locations/global/workloadIdentityPools/claude/subject/wimse://identity.anthropic.com/org/<your organization ID>/agent/<agent ID>
```

Here `123456789` is an example project number and `claude` an example pool ID. She copies the subject from the channel's **Advanced** tab in Claude's admin settings. If the channel is deleted and recreated, its agent ID changes and the grant needs updating.